"The Creative Lenses" is the second part of the Claude Academy course "AI Fluency for creative work". It contains two lessons, one for each lens. The first is "The creative value lens" and the second is "The production lens". In the course outline, this part follows the Introduction and comes before the part called "The AI Fluency Framework".